**Making a text article citable by Claude**

To have Claude cite from a piece of raw text, such as a help center article, wrap the text in a content block and turn citations on inside that same block. With the Claude API and the Anthropic Python SDK, each article can be appended to a list like this, with `body` as the article text and `title` as its heading:

```python
documents = []
documents.append(
    {
        "type": "document",
        "source": {"type": "text", "media_type": "text/plain", "data": body},
        "title": title,
        "citations": {"enabled": True},
    }
)
```

The block type is `document`, and the setting that makes it citable is the `citations` field with `enabled` set to `True`.